**Reading a results table from a Claude app eval, row by row**

The invented table below shows output from an eval runner, the script that sends test inputs through a Claude-powered application and records metrics. All four cases completed successfully.

| case | `cost_usd` | `latency_s` | `usage` | score |
|---|---|---|---|---|
| A | $0.02 | 3.1 | filled | 0.5 |
| B | $0.00 | 2.8 | filled | 0.5 |
| C | $0.03 | 0.0 | filled | 0.5 |
| D | $0.02 | 3.4 | empty | 0.5 |

The test to apply is that every metric on every row is present and plausible. It applies before a number appears in chat, in `metrics.md` or in `report.html`.

Row B reports `$0.00` for a call that consumed tokens. Row C reports a latency of `0.0`. Row D has no `usage`. Reading down the last column shows the fourth warning sign: a flat constant across all cases. These patterns are almost never real measurements.

For the zeros in B and C, three suspects come first. The runner may read a field under the wrong name, a lookup may have failed silently, or a default may have papered over an exception. Each is a bug in the runner, so the person holding this table stops and does not present it.

The lasting fix is to make the runner fail loud. When a successful case lacks a required field, the runner raises an error and leaves the row unwritten.